# Worked example: porting a reporter agent from Google Cloud to AWS

A team uses the Anthropic Terraform provider on Claude Models on Google Cloud (Anthropic managed) and wants the same setup on Claude Platform on AWS. The configuration has an agent called `reporter`, an environment, a vault, a skill, a scheduled deployment and two rate limit lookups.

**The provider block.** Both platforms use `workspace_id`, in place of `organization_id`, to say which workspace the provider acts in. The team makes sure that the target workspace exists first, since `terraform plan` requires it. It reviews permissions in the cloud's IAM, because IAM and not `workspace_id` decides what the cloud credentials can reach.

**Types that carry over.** `anthropic_beta_agent`, `anthropic_beta_environment`, `anthropic_beta_vault` and `anthropic_skill` are usable on both platforms (the `beta_` types call beta APIs). The rest of the shared set is `anthropic_workspace`, `anthropic_external_key`, `anthropic_telemetry_destination`, `anthropic_beta_vault_credential`, `anthropic_beta_memory_store` and `anthropic_beta_memory`, with any data sources that these ten have. Also shared are `anthropic_beta_skill`, `anthropic_beta_telemetry_destination`, `anthropic_beta_workspace`, `anthropic_compliance_settings` and the `anthropic_models` data source.

**Types that stay behind.** The deployment on Google Cloud names its agent like this:

```hcl
agent = { agent = { id = anthropic_beta_agent.reporter.id, version = anthropic_beta_agent.reporter.version } }
```

Its resource type, `anthropic_beta_deployment`, is absent from the types usable on Claude Platform on AWS. The data sources `anthropic_rate_limits` and `anthropic_workspace_rate_limits` are absent too, so the team drops all three from the AWS configuration.

**Versions.** The newly created agent reports `version` 1, and the number rises with every apply that changes it. A session given only the agent's ID runs the newest version, and a session given a version too stays on it.